The `RULES.md` of tinyshop, a sample shop service in Anthropic's claude-cookbooks repository, sets access by role. A customer reads only their own orders, while staff and admins read any order, and nobody else reads any order at all. Refunding, importing, and exporting data about more than one customer are reserved for staff and admins. On the web page the staff panel appears only to staff and admins, but the server checks every action anyway.